`SetGoal` became a built-in tool name in the managed configuration of Claude Desktop v6.6395.0 (2026-11-17), taking the place of `ProposeGoal`. The change applied to two keys that refer to built-in tools by name: `builtinToolPolicy` and `disabledBuiltinTools`. Entries in either key that said `ProposeGoal` were still accepted by that release.